**Does Contract Reasoning use a team of subagents, say a planner, a verifier and a writer?**

It does not. Reader agents are the only subagents in the design of the Contract Reasoning skill, part of Anthropic's experimental Claude for Healthcare plugin, and they are spawned as plain typed Agent calls. The readers are defined in `documents-reader-mcp.md` and `documents-reader-cli.md`.

The other work happens elsewhere. The session that you talk to runs `SKILL.md`, which covers planning, triage and the chat answer. The sweep in `sweep.mjs` runs toolless `claude -p` extractions, and schema triggers verify exact citations at insert time. If the plugin's readers are missing, the sweep instructions refuse to substitute a general agent, because it would carry none of the readers' restrictions.